A payroll software vendor is adopting Claude Opus 5 for an agent that rewrites an old calculation engine. The lead developer can't decide how hard the model should work, so he pasted in the setting that the team used with its previous model.

The setting in question is effort, the parameter that controls how much the model thinks. On Claude Opus 5 the default level is `high`, and that is the place to start. From there, the level should move according to the team's own evals, the test cases it uses to measure quality. Demanding coding and agentic work, such as this engine rewrite, is the case for stepping up to `xhigh`.

The pasted value should not be trusted as it stands. When effort defaults come over from a prior model, the developer should re-run an effort sweep, comparing the levels on the team's own evals.